Two partners run a small translation agency. One works on an Apple laptop and the other on a Windows desktop, and they want to know whether both can use Claude in their Microsoft apps and what kind of subscription it takes.

Both partners qualify as long as they are on a paid plan. Anthropic states that all Mac and Windows users on paid plans can access Claude for Microsoft 365, the add-ins that bring Claude into Excel, PowerPoint, Word and Outlook. One difference among the apps is worth knowing: Claude for Outlook was announced as available in beta on all paid plans, while Claude for Excel, PowerPoint and Word became generally available. An admin can deploy the add-ins from Microsoft AppSource through the Microsoft admin center.